**Q: Our managed settings have a wildcard shell allow rule that starts with `$HOME`. I assumed Auto mode always honors allow rules in managed settings, but it seems to be ignoring this one.**

That assumption no longer holds. Claude Desktop v6.6395.0 (2026-11-17) changed Auto mode in Code to ignore some wildcard shell allow rules, and it ignores them in managed settings too. Examples are rules that name no program and rules that start with `$HOME`, like yours.

An ignored rule doesn't settle the matter either way. Auto mode's safety check decides those commands instead. Only some wildcard shell allow rules are affected, so review yours for those patterns.